Changing a customer's whole development lifecycle, starting when a meeting ends and finishing when its outcome ships to production, is a broader goal than automating small pieces with Claude. CTO Pooja Brown named that broader goal as what Tribe AI wants to do. In her interview with Anthropic she said the company sells outcomes instead of AI, such as doing things faster, doing them better, differentiating with customers and reducing cost.